**My plan for orgs that go 404 on the Compliance API's Security posture endpoint: drop them from the daily loop and send their open items to a reviewer. Anything wrong with that?**

Both parts need changing. When an organization that previously returned a 200 gives a 404 on several runs in a row, resolve its placeholders (stand-in records for what the endpoint or your stored Activity Feed events lack) and its unresolved mismatches with no review. Do this whatever the cause turns out to be. Leave the organization in the loop and keep calling it; if it returns a 200, reopen those items. The run of 404s itself still needs a person, once.